Claude Console feedback consists of the ratings and comments that members choose to send with the **Feedback** option. On Claude Platform this data is encrypted with Anthropic's key, even in an organization that uses customer-managed encryption keys (CMEK). Unlike some other features whose data stays under Anthropic's key, it has no setting that turns it off.